**When users connect my MCP server in Claude, the consent screen asks for every permission we have. They only needed to read orders. Why?**

Most likely your `401` challenge leaves out the `scope` parameter. With lazy authentication, your server refuses a protected tool call using a `WWW-Authenticate` header, and the optional `scope` in that header tells Claude which scopes to request during authorization. When it's missing, Claude asks for all the scopes your protected resource metadata advertises in `scopes_supported`, and adds `offline_access` if your authorization server metadata lists it. The result can be an over-broad consent prompt.

Name the minimum scopes your protected tools need:

```http
WWW-Authenticate: Bearer error="invalid_token", error_description="Authentication required for this tool", resource_metadata="https://example.com/.well-known/oauth-protected-resource/mcp", scope="orders:read"
```